Reviewing code for races and writing tests are different skills, and Claude Managed Agents (beta) lets each skill live in an agent of its own. You create one agent per skill with the Python SDK's `client.beta.agents.create`, passing `name`, `description`, `model`, `system` and `tools`. The lead agent that coordinates the multiagent session is created afterwards, because its `multiagent` config refers to the specialists by ID. With `reviewer` and `test_writer` already created, the lead's roster reads:

```python
multiagent={"type": "multiagent_20261001",
            "subagents": {"type": "enabled",
                          "predefined_agents": [reviewer.id, test_writer.id, {"type": "self"}],
                          "inline_agents": {"type": "disabled"}},
            "workflows": {"type": "enabled", "predefined_agents": [reviewer.id],
                          "inline_agents": {"type": "disabled"}}}
```